**Checking whether a refusal left anything stored**

Before an agent rewrites a turn after a refusal on a Claude API message thread (beta), it should find out what was refused. The standard recovery, a new thread without the offending turn, exists because the API might hold that turn. One kind of refusal is different: the summary produced for compaction was declined and the API stored nothing, so the standard recovery is not applicable. You can recognize this kind by a `compaction` block in the response that stopped with `"refusal"`.